**Design note: adding a time cue to a Claude Opus 5.5 research agent**

*Proposal.* Make a Claude API agent finish sooner with two changes. The first is a sentence placed at the end of the task in the first `user` message:

```
Time matters here: do not spend time that can be avoided, and the earlier a correct result is obtained, the better.
```

The second is a clock, the elapsed whole seconds added to the end of the newest `user` message before every request:

```
[elapsed 252s]
```

*Evidence.* Anthropic tested both together with Claude Opus 5.5 at `medium` effort on an internal set of 70 research-level physics problems, four attempts each. The typical-problem figure is the median of per-problem ratios. For a single agent, typical time fell 7%, typical cost fell 4%, and the score dropped 3.0 points out of 100 (95% interval 0.4 to 5.6 lower). For a team, meaning a lead agent able to start helpers, typical time moved 3% or less and the score showed no clear change.

*The average misleads here.* The single agent's average time fell 14%, but one problem accounts for all of it. On that problem the agent without the changes ran code for about half an hour per attempt. Remove it and the averages are about equal.

*Acceptance rule.* Report typical and average time separately, and check which tasks produce the saving. The Claude API skill's `hillclimb` search offers a model for the decision: it tries one change per round on the full evaluation set, keeps it only if the number moved and the predicted mechanism appears in usage data, stops after three empty rounds in a row, and confirms the winner on fresh runs.